Unified Claude is a feature of Claude Desktop that combines chat and Claude Cowork behind a single message box. The user types into that box without first choosing between chat and Cowork. Anthropic's Claude changelog describes it as generally available and on by default in current versions of Claude Desktop for organizations that use Amazon Bedrock, Google Cloud, or Microsoft Foundry.